A recipe app generates meal plans through the Claude API, and its latency tuning has produced a winning setup with five changes switched on. One of them shortened the wait when it was first timed against the original setup. Switching it off in the winning setup now makes no difference that the eval can detect. The developer is tempted to leave it in because it once helped.

A measured latency search, in which many changes are weighed on an eval, has a rule for this. Each kept change is removed once from the chosen result, in the same passes over the eval tasks as that result. A kept change whose removal changes nothing measurable on what it targets comes out, since fewer changes is better.

The developer checks the removal against what that change was meant to improve, sees no measurable movement, and carries four changes forward.